**Userless authentication in MCP is not on by default**

A daemon process or scheduled service that connects to a Model Context Protocol (MCP) server does not get userless, machine-to-machine authentication automatically. The capability stays inactive until someone deliberately opts in. The reason is that it is delivered as an MCP extension, and extensions as a category are never switched on by default. The one that provides this capability is OAuth Client Credentials, identified as `io.modelcontextprotocol/oauth-client-credentials`, and whether it is available at all depends on the client in use.